A paralegal at a small software company has been asked to make sure the check of the privacy policy against the team's actual practice happens regularly, and she assumes the tool will run itself once installed. It will not. The `policy-monitor` skill in the privacy-legal plugin of Anthropic's claude-for-legal repository compares saved privacy work against the policy, and it recommends a weekly run triggered by a recurring reminder that the user sets up in a scheduler of their own, such as a calendar, a task manager, or CI. The command to run is:

```
/privacy-legal:policy-monitor
```

With no argument, or with `--sweep`, that command runs sweep mode. Scheduled execution requires a scheduled-tasks integration, and the plugin does not bundle one. So she creates a weekly calendar reminder that prompts her to run the command.